# Review Notes: First Draft of a Meal-Plan Prompt

A developer following Claude Academy's course Claude with Google Cloud's Vertex AI submitted the prompt below. Its goal is to generate a one-day meal plan for an athlete based on physical characteristics and requirements.

```
What should this person eat?

- Height: {prompt_inputs["height"]}
- Weight: {prompt_inputs["weight"]}
- Goal: {prompt_inputs["goal"]}
- Dietary restrictions: {prompt_inputs["restrictions"]}
```

The developer's comment read: "This seems too thin. I plan to restructure it with XML tags and rewrite the opening question in one edit before testing anything."

**On the draft.** Approved as written. It matches the course's intentionally basic first attempt: one question and a line for each of the four inputs. An initial prompt should be simple even when you expect poor results, since its job is to set a clear baseline to improve from.

**On editing before testing.** Run the evaluation first. Prompt evaluation, the automated testing of prompts, is what leads into engineering practices such as structuring a prompt with XML tags. Without a baseline score, the restructured version has nothing to be compared with.

**On combining the two edits.** Please split them. Change one thing, evaluate the impact, and then choose between keeping the change and trying a different approach. If the XML tags and the new wording arrive together, you will not learn which technique helped this use case.

**On when to stop.** Applying a technique and re-evaluating are the last two steps of the prompt engineering cycle. Repeat that pair until the performance satisfies you, and look for a measurable gain in the evaluation scores on each iteration.